A data engineer uses Claude Code with a model her team deployed under its own custom name. One afternoon a message is flagged, and the session moves to a different model by itself. She needs every request in her test run to stay on the one deployment.

This follows from Claude Code 2.1.312. Claude Code can switch models automatically after a flagged message, and that release extended those switches to model names Claude Code doesn't recognize, such as custom deployment names. Before that change, her custom name was outside their reach. The switches can be turned off with an environment variable:

```bash
CLAUDE_CODE_DISABLE_REFUSAL_FALLBACK=1
```

Once it is set, Claude Code no longer makes these automatic model switches after a flagged message.